A tooling lead wants to see how many times a part gets clamped, which sides are reached each time, and on what kind of machine. Her plant has not yet written up its machining information, so she also wonders how machines will be named.

The geometry estimate contract in the claude-for-manufacturing plugin (anthropics/claude-plugins-official) records this in `setups`, a list of objects. Each entry has `setup_seq`, `faces` (which faces are reached), `fixture_note` and `machine_class`. The list is marked Degrades, whereas the neighboring `operations` list is required.

For naming, `machine_class` is a class taken from the `### Machining data` section of the Plant context. When that section is absent, as at her plant, the field holds the class as named. Operations point back to their setup through their own `setup_seq`.